# Design note: an automated job that publishes Plugins

**Goal.** A build job uploads new organization-owned Plugins through Create Plugin, `POST /v1/organizations/plugins`, in the Claude Plugins API.

**Eligibility.** The job works only for a Claude Enterprise organization. The Plugins API is unavailable to Claude Platform (Claude Console) organizations and to organizations with HIPAA readiness enabled.

**Credential.** The job authenticates with an Admin API key that has the `write:plugins` scope.

**Throughput.** The rate limit is 60 requests per minute per organization. That allowance is shared among all Plugins API requests that create, change, or delete something, so the job competes with any other tooling that writes through the API. It paces its uploads accordingly.

**Destination.** `marketplace_id` is a configuration option. When set, it holds an ID starting with `marketplace_` for an organization-owned `manual` marketplace, one that receives uploads instead of synchronizing from a repository. When unset, Plugins land in the organization's library marketplace, which is also organization-owned and `manual` and is created the first time it is used.

**Change descriptions.** The job fills the optional `release_notes` field from the build's change summary and trims it to 5,000 characters. The text is stored with the version and shown in its version history in claude.ai.

**Retry policy.** A generic rule of retrying every 503 would break here. A 503 with `error_code` `registration_pending` means the Plugin and version are already stored, with their IDs in `details`, but are not yet usable in claude.ai. Repeating the create would return `plugin_name_taken`. The job instead reads the Plugin's ID from `details` and creates a version on it, which completes the Plugin.